**Update Bundle Repositories usually refuses former names, but not always**

Update Bundle Repositories, in the beta Claude Tag API for Claude Enterprise organizations, normally refuses an entry whose name has since changed on GitHub. That refusal has exceptions when another repository or GitHub organization has taken the old name. If the API accepts the former name, the Bundle can gain access to a different repository from the one your saved list meant. Resending a saved list after renames on GitHub is therefore a security risk, and a successful response doesn't confirm that the intended repository was granted.